**Thought every Claude model took `"enabled"` for thinking**

*I've set `thinking.type` to `enabled` for ages and assumed it was universal. Is there some model where that fails?*

Yes. The `enabled` type selects extended thinking, a deprecated setting for earlier models that uses a fixed `budget_tokens` budget. A model without extended thinking rejects it, and the Claude API answers with a 400 `invalid_request_error`:

```text
"thinking.type.enabled" is not supported for this model. Use "thinking.type.adaptive" and "output_config.effort" to control thinking behavior.
```

The message names the replacement. Set `thinking.type` to `adaptive`, and control thinking behavior through `output_config.effort`. In practice that means migrating requests that set `budget_tokens` over to adaptive thinking and effort. Changing the budget number won't fix it, since the model has no extended thinking to budget.